**Strict tool use with `tool_choice` at `auto`**

Strict tool use, turned on with `strict: true` in a tool definition, is the Claude API feature for tool inputs that match the tool's `input_schema`, its JSON Schema of expected parameters. When matching inputs are the goal, it serves as the alternative to forced tool use (the `any` and `tool` types of `tool_choice`). Leave `tool_choice` at `auto`, a value that every Claude model accepts. Under `auto`, Claude still determines whether to call the tool at all.